An accounting export for a transcription-cleanup service used to label each line of Claude spending by grouping the legacy cost report on `description`. The developer porting it to `GET /v1/organizations/analytics/cost` finds no such grouping, and the query already uses all five allowed dimensions.

On this endpoint, part of Claude Platform's beta Usage and Cost Analytics API, the `description` grouping is gone. What `/cost` offers is a split by `cost_type` and by `token_type`. Neither counts toward the maximum of five `group_by[]` dimensions, so the export can keep `model`, `workspace_id`, `api_key_id`, `service_tier` and `product` and still add both splits.

The page-size logic needs a change too. `limit` counts rows, but the extra rows created by a `cost_type` or `token_type` split are excluded from that count, so a page can hold more rows than `limit`.